The plus button in Claude's new Organization settings layout is the control for inviting members. It is located at the top of the page, the same area that holds Search, and not inside the menu of sections. This layout is the one Team and Enterprise plans are getting, recognizable by the search box sitting at the top of the page.